"I set it at the top, so why does this channel act differently?" asks the Slack admin of a veterinary clinic network. He changed an organization-wide value for Claude, yet the scheduling channel seems to ignore it.

A channel's Claude Tag settings have three possible origins: the channel itself, the channel's workspace, or the Slack defaults, which are the organization-wide values set in claude.ai. Looking at one level shows only part of the picture.

The Claude Tag API, in beta and limited to Claude Enterprise organizations, combines the three levels and names the origin of each value. Reading the scheduling channel with `include_inherited` set to `true` returns the settings that apply there, along with a `sources` object that says which level supplied each one. With that, the admin can check whether Claude follows the clinic network's policy.